# Single Items and Whole Books in Anthropic's Sales Plugin

A seller's book is the full set of accounts and deals the seller is responsible for. The skills in the Sales plugin from anthropics/knowledge-work-plugins differ in how much of it they look at, and that gives a way to sort them.

Some concentrate on one item. `deal-review` examines one opportunity and reports its health score, risks, qualification gaps and next actions. `deal-advance-gap` identifies what a deal lacks to move to the next stage and to close, and attaches owners and dates. `deal-slip-scenario` starts from a deal that slips, shrinks or is lost and models the effect on the seller's number. `route-lead` settles who owns an unrouted lead or opportunity and drafts handoff notes, while `account-plan` builds or refreshes a strategic account plan and syncs its key fields to the CRM, the customer relationship management system.

Others scan many items. `deal-signals` raises alerts across the book for deals gone quiet, slipping close dates, champion changes and competitor mentions. `account-tiering` scores a list of accounts, or the whole book, and tiers them by fit and engagement.

Two work at either scale. `lead-triage` can score one inbound lead or rank a lead backlog against the ICP (ideal customer profile). `expansion-whitespace` looks for expansion plays in an account or a book, and returns evidence and the opportunities to create.

The plugin draws on a team's CRM, email, calendar, chat and call recorder. With nothing connected, its skills work from an uploaded file, such as a list of accounts, a pipeline export or a transcript.